A generic handler that tracks creation, archival and deletion works for most Claude Managed Agents resources, but not for all of them. Vaults, vault credentials, agents, deployments, environments and memory stores each have webhooks for all three moments, such as `agent.created`, `agent.archived` and `agent.deleted`. Sessions have a deletion webhook but no `.created` or `.archived` type, and deployment runs report only started, succeeded and failed. The field to switch on is `data.type`, whose value is a resource prefix, a dot and an event name.